# When is each message thread setting decided?

Settings on a message thread (beta, Claude Messages API) have different deadlines. A thread stores the conversation on the server, and the SDK helper creates and continues it.

## At helper creation
The structured output format belongs here, and no later turn can replace it. Getting the parsed value differs by SDK:

- **Python, TypeScript:** `thread.parse(...)`.
- **Ruby:** `output_config: {format: MyModel}` passed to `thread(...)`, then `reply.parsed_output`.
- **C#:** create with `client.Beta.Messages.Thread<T>(...)`.
- **Java:** create with `thread(...)` and `outputConfig(MyClass.class)`.
- **Go:** `Send` fills the struct that `Params.OutputConfig.Format.Schema` points to.
- **PHP:** `send()` sets `parsed` on text blocks if `outputConfig` names a model class.

## At tool runner creation
The beta tool runner uses a thread by default. Opt out while creating it: `thread=False` (Python), `thread: false` (TypeScript, C#, PHP, Ruby), `BetaToolRunnerParams{DisableThread: true}` (Go) or `ToolRunnerCreateParams.builder().thread(false)` (Java).

## Before the first response
`system`, `tools` and the fixed fields (those whose values are stored with the thread) lock once a response exists. From then on, the helper refuses a turn with changed `system` or `tools`, and the API rejects a changed fixed field. The remedies are a new thread from `thread.params`, or `thread.fork()` followed by an update before the fork's first turn. On a model with preserved thinking, a `system` or `tools` change should use the params with the thinking blocks left out.

## Between turns
Other fields change through `thread.update(...)`, or in Go through an assignment such as `thread.Params.MaxTokens = ...`. No request goes out, and all following turns use the new value.